**Q: I keep seeing "prompt caching" mentioned for the Claude API. What is it for, in plain terms?**

Prompt caching is a Claude API feature with two goals: faster responses and a lower cost for text generation. It gets there by saving the computational work Claude did on an earlier request and reusing it when the same content arrives again. Normally that work is thrown away once a request finishes, so resending a long text means Claude processes it from scratch. With caching, the saved work is picked up instead. The gain depends on repetition, so it helps only when your requests keep including content that Claude has already seen.